`client.beta.memory_stores.memories.retrieve` reads one memory, a single text file, from a Claude Managed Agents memory store (public beta). It takes the memory ID positionally and the store as `memory_store_id`, and the text is in `content`. The method defaults to `view="full"`, so content is included without asking; `view` matters mainly on list endpoints. In the Python SDK:

```python
mem = client.beta.memory_stores.memories.retrieve(memory_id, memory_store_id=store.id)
print(mem.content)
```